A developer starting an invoice-processing service wants to upload documents to Claude Platform and give the agent some skills. An old team wiki page says both features need an opt-in header, so he goes looking for the current values before writing any code.

There is nothing to look up. The Files API and the Skills API are both out of beta and need no beta header, so his new requests to them can omit it. The older values, `files-api-2025-04-14` and `skills-2025-10-02`, still work but return the old beta response shapes.

One exception matters if the service also uses Claude Managed Agents, which remains in beta. Listing the files of a particular session means filtering `files.list` by `scope_id`, and that filter requires the `managed-agents-2026-04-01` beta header, which has to be passed explicitly.